**Q: Hi! Newbie here. In QuickDesign, does the Seedance image-to-video model make clips as long and as sharp as the reference-to-video one? And does it have sound?**

On length and format the two match. The QuickDesign skill's card for `seedance-2.0-i2v` (Seedance 2.0 Image-to-Video) says it shares the 4–15 second duration grid of `seedance-2.0-r2v` (reference-to-video), along with the same resolutions and the same aspect ratios. It does have sound, since native audio is supported. What i2v is missing is a voice continuity primitive, the thing R2V provides through `--reference-audio` for multi-segment videos. The skill still treats R2V as the default for UGC.